A developer at a recruiting platform wants a log line whenever a candidate's tile switches between live picture, profile image and plain name, and he needs to know which states the Zoom SDK reports.

In Custom UI mode of the Zoom Windows Meeting SDK, a change in what a video element shows arrives through a method of `ICustomizedVideoContainerEvent`:

```cpp
void onRenderDataTypeChanged(IVideoRenderElement* pElement, VideoRenderDataType dataType) override;
```

The first parameter is the video render element whose data type changed, and the second gives the type. The partner-built Zoom plugin's Virtual Method Implementation Guide (anthropics/knowledge-work-plugins), written for SDK v6.7.2.26830, lists three `VideoRenderDataType` values: `VideoRenderData_Video` for video, `VideoRenderData_Avatar` for the avatar and `VideoRenderData_ScreenName` for the screen name.

His logging code compares `dataType` with those three values. The callback is one of the 6 methods that the interface requires.